**Glossary: file policy terms in the browser toolset**

These terms belong to the browser toolset, a beta class in Anthropic's Python and TypeScript SDKs that connects Claude to a browser.

**File policy.** The object passed as `file_policy` in Python or `filePolicy` in TypeScript. When it is absent, the SDK rejects any upload that names a path or a document ID.

**Shipped policy class.** Each SDK includes one. Python imports `BetaLocalFilePolicy` from `anthropic.tools.browser`, and TypeScript imports `BetaNodeFilePolicy` from `@anthropic-ai/sdk/helpers/beta/toolsets/node`. Both examine paths on the filesystem of the process where the SDK runs. A browser on that same filesystem is protected, while a remote or hosted browser is not and calls for a different setup.

**Upload roots.** The list given as `upload_roots` or `uploadRoots`, such as `["/task/uploads"]`. The SDK resolves every upload path, following symlinks, and refuses the upload when the result lies outside these directories.

**Download directory.** The path given as `download_dir` or `downloadDir`, such as `"/task/downloads"`.

**Expose option.** The flag `expose_download_paths` or `exposeDownloadPaths`. A download's `path` reaches the state report only when two conditions both hold: the flag is true, and the file sits inside the download directory.

**Overlap error.** The configuration error that the policy raises when the download directory is an upload root, lies inside one, or contains one. A symlink can slip past this check, so it is up to the developer to confirm that no link merges the two locations or nests one in the other.

```python
from anthropic.tools.browser import BetaLocalFilePolicy

policy = BetaLocalFilePolicy(
    upload_roots=["/task/uploads"],
    download_dir="/task/downloads",
    expose_download_paths=False,
)
```